A timestamp or the current page placed at the top of the system prompt silently breaks prompt caching on every request, and the authors of Anthropic's September 2, 2026 commerce agents guide name it as the mistake they encounter most. The fix is to move such content to the very end of the request. It can sit in a tagged block inside the newest user turn, or it can be appended to the messages array as a system-role message when the model supports mid-conversation system messages. The guide calls content of this kind, which changes within a session, volatile.